# Worked Example: Rating One Week with Business-Pulse

This example applies the default thresholds of the business-pulse skill, part of Anthropic's Small Business plugin, to an imaginary business. The skill's pulse report gives green, yellow or red ratings by section and then an overall status.

**Cash runway: 4 months.** The defaults are green at 6 months or more (a figure marked to confirm with the owner), yellow at 3–6 months and red under 3 months. Four months is yellow.

**Accounts receivable (AR) aging: the oldest invoice is 40 days past due.** Green requires no invoices past 31 days, and any invoice 31–60 days late is yellow. Red would need an invoice 60+ days past due, or a 61+ day bucket worth more than 10% of AR. This is yellow.

**7-day sales: up 2% on the prior 7 days.** A change of 0% or more is green, -10% to 0% is yellow, and below -10% is red. This is green.

**Pipeline: 100,000 weighted, against a 40,000 monthly revenue target.** Coverage is weighted pipeline divided by the target, which should be confirmed with the owner. The result is 2.5x. Since 2x or more is green, 1–2x yellow and under 1x red, this is green.

**Overall status.** The pulse takes the worst section status. Both Cash & Finance measures above are yellow and nothing is red, so the overall status is yellow.

Now add one risk: a named customer with a dollar amount attached and a deadline five days away. The rollup has an override for any individual risk that names a specific customer with a dollar amount and a deadline within 7 days. The overall status becomes red regardless of section colors.